**Can Claude do symbolic algebra, juggle time zones, or spin up a small SQL database inside the code execution container? Or is it only dataframes in there?**

It has libraries for all three. Beyond the data science stack, the container behind the Claude API's code execution tool includes two math packages, sympy and mpmath, and four utilities: tqdm, python-dateutil, pytz and sqlite3. For your examples, that means sympy for the algebra, pytz and python-dateutil for dates and time zones, and sqlite3 for a local database. They are all pre-installed in the Python 3.11 environment. Plan around what ships with it, since the container is cut off from the internet and nothing further can be installed while it runs.